**company-info.txt in the S&P Global earnings-preview-single skill**

`/tmp/earnings-preview/company-info.txt` is the file that Claude writes immediately at the end of Phase 1 of `earnings-preview-single`, an S&P Global plugin skill in the anthropics/financial-services repository. It records the company's identity, its dated market cap, the next earnings date and quarter, and a short description. The quarter must appear exactly as the API returned it.

```
TICKER: [ticker]
COMPANY: [full name]
INDUSTRY: [industry]
MARKET_CAP: [value] (as of [date])
NEXT_EARNINGS_DATE: [date]
NEXT_EARNINGS_QUARTER: [Q# FY#### exactly as returned by API]
BUSINESS_DESCRIPTION: [2-3 sentence summary]
```